**Q: When should I DM Claude in Claude Tag?**

Send Claude a direct message (DM) about anything you would DM a human teammate about. Work that is only yours is the clear case.

Know the trade-off before you choose it. In a DM, Claude's answer stays with you, so a colleague with the same question has to ask again. Any correction that Claude saves in the DM also stays with you and does not improve its replies for anyone else. That is fine when nobody else needs the result. If teammates could use the answer too, Claude Tag serves them better when you ask in the public channel where that work happens.